**Claude on AWS: the three options**

Claude on AWS is Anthropic's partner page for organizations that want to use Claude inside an Amazon Web Services environment. It lists three ways to do so. Two are API options: Claude Platform on AWS and Claude on Amazon Bedrock. The third, Claude Enterprise in AWS Marketplace, is labeled as Apps, meaning products that employees use rather than an API that developers call.